**Q: Our OAuth authorization server is only reachable internally. Can the Owner still add our tunneled MCP server in Claude Enterprise with the usual custom connector steps?**

It depends on how that server is set up on the MCP tunnel. The same check applies when the authorization server's source-IP allowlist blocks Anthropic. Two cases replace the standard steps:

- **The authorization server has no route on the tunnel:** follow the procedure to set up OAuth sign-in through the tunnel.
- **It has a route, but you have no split metadata:** follow the procedure to set the Tunnel OAuth configuration.

With both a route and split metadata, the standard steps apply once `authorization_servers` in the MCP server's `/.well-known/oauth-protected-resource` lists that route's hostname.